**The spacing of `ping` events and what it means for timeouts**

`ping` events fill long pauses when the Claude API streams structured outputs, its schema-following responses. Consecutive pings can be 30 seconds apart. An idle timeout, the limit on how long a connection may go without receiving anything, therefore has to be set higher than 30 seconds. A setting at or below that figure can expire in the gap between two pings.